**Q: How many user profiles per customer for a promptable offering with EFS? One of our customers also serves Claude to its own customers, if that matters.**

It matters. For a promptable offering with Enterprise Frontier Safeguards (EFS), use a single user profile for each end customer, which is the term for one of your own customers. The exception is an end customer that serves Claude to its own customers: that end customer gets two user profiles. As an example, if you have three eligible end customers and one of them serves Claude onward, you need four user profiles: one each for the first two and two for the third. Don't put a promptable offering's traffic under a user profile shared between end customers.